Kenji, a product manager for a clinic-scheduling startup, is planning a release in which the company's Zoom chat app asks for a different set of permissions than before. He wonders whether customers who connected the app months ago will carry on untouched or will have to do something.

They may have to act. The partner-built Zoom plugin in Anthropic's knowledge-work-plugins GitHub repository includes a Team Chat API token management example, and it lists this among its pitfalls: "When you change scopes, existing users may need to reauthorize." Scopes are the permissions that an app requests, and reauthorizing means that the user authorizes the app again.

The warning says "may", so reauthorization is a possibility and not a certainty for every scope change. Kenji cannot assume that current users will be unaffected, so his release plan allows for existing customers being asked to authorize the app once more.